**Keeping confidential background away from web searches**

Only one field of `project.json`, `notes`, stays away from the web-searching steps of the Clinical Trial Forecast skill in anthropics/life-sciences. All the others reach those steps, so `forecast_scope.md` tells Claude to keep anything the background marks as confidential out of them. The web-enabled researchers are never shown the original request in `question.md` or the person's background file. They work from a restatement giving the trial, what is being forecast and any guidance on where to look, which is stored in `public_thesis`.